**Two CMEK symptoms, one retention setting**

*Chasing two oddities while setting up our own encryption key for Claude. One attach attempt was refused with a message about inference data retention, and I also can't see an Encryption key setting on the workspace. Separate bugs?*

They share a cause and a fix. A customer-managed encryption key (CMEK) needs a workspace that retains data. The refusal message means that your organization uses legacy zero data retention (Legacy ZDR), and the **Encryption key** setting exists only on workspaces that retain data. Select **Standard data retention** for the workspace, which addresses both, and then attach the key. The order matters: change the retention option first and attach second.